**Projects and the context window in Claude**

Projects in Claude use retrieval-augmented generation (RAG). With RAG, only the relevant content is loaded into the context window, which is the amount of content Claude can take in, measured in tokens. As a result, Claude can work with larger amounts of information. For users on paid plans (Pro, Max, Ultra, Team, Enterprise), using projects effectively is one of the recommended ways to optimize available context space.